A ski resort's app team builds on AWS, its sister resort builds on Google Cloud, and both want the same trip-planning agent. The architect writing the shared proposal needs three lines filled in: where the feature runs, how mature it is, and what happens to past conversations.

Claude Managed Agents is offered in beta on the Claude API, Claude Platform on AWS and Claude Models on Google Cloud (Anthropic managed), so both teams have an option. Its beta header is:

```
managed-agents-2026-04-01
```

Sessions are stateful resources, and their transcripts persist until you delete them; a team that wants old ones gone has to delete them. Managed Agents is not eligible for zero data retention (ZDR). The one exception is self-hosted Managed Agents under Legacy ZDR, where self-hosted means the sandbox runs on your own infrastructure.